A sales assistant starts chatting before the user has connected their CRM account. The developer plans to hand the credentials to the conversation later, finds a matching parameter on the SDK's session update method, and gets the reply "Not yet supported".

In Claude Managed Agents, a session's vault IDs are its references to MCP credentials, and the `vault_ids` field that carries them is create-only. The update parameter exists in the SDK, but the API rejects it, so its presence in the method signature does not mean that it works.

Vaults must be attached when the session is created. For the sales assistant, the order of steps changes: the CRM credentials are put in place first, and `vault_ids` is passed at session creation (`client.beta.sessions.create()` in the Python SDK). Although `sessions.update()` can change `agent.tools` and `agent.mcp_servers` on an idle session, it cannot add a vault afterward.